The CLAUDE.md of the Anthropic SDK for Rust (anthropics/anthropic-sdk-rust) requires the docs of each public item to stand alone. It lists how to achieve that:

- Name or link a product term on first use ("message batch", not "the batch").
- Repeat a noun where a pronoun could mean two things.
- Give each case its own sentence.
- List three or more conditions as bullets.
- Say what follows from a rule: what fails, and what to do instead.

The reason it gives is that an editor's hover shows nothing else.